**Chat only follows the user**

The **Chat only** value of **Claude Desktop home** in Claude for Government follows the user, not the device. It applies on every computer where that user signs in. As a result, someone set to **Chat only** because one Windows device does not meet the Cowork virtualization requirements also loses Cowork, the agentic workspace in Claude Desktop, on computers that are ready for it.